`role_type=2` identifies the agent in the Zoom Cobrowse SDK, meaning the support staff member who views or assists a customer. In the typical production flow described by the zoom-cobrowse-sdk skill of the partner-built Zoom plugin, the agent joins second, after the customer has started the session. The agent enters the customer's PIN, the backend validates the PIN and the session state, and the backend returns an agent JWT. The agent then opens the Zoom-hosted desk iframe, or a custom npm agent UI in BYOP (Bring Your Own PIN) mode.